Two shades of pink appear among the node fills that the Playground plugin's code-map template (`code-map.md`, in Anthropic's anthropics/claude-plugins-official repository) sets for light-themed architecture diagrams. The darker one, #fbcfe8 (pink-200), marks third-party services and APIs, which form the External layer. The lighter one, #fce7f3 (pink-100), marks database, cache and storage components, which form the Data layer.